**Q: Which credential updates an end customer's key and bucket settings for EFS? And what does a 404 from those calls mean I should do?**

Use the access token of a user or a service account that has the admin role in your Anthropic organization. That is the credential for the data controls API, the beta API through which a platform sets an end customer's own key and bucket on their user profile for Enterprise Frontier Safeguards (EFS, in beta) on Claude Models on Google Cloud (Google managed). The API reference lists the calls.

If the calls return a 404 error, ask your account team. A 400 error when setting a key or bucket is expected until the customer proves project ownership and Anthropic approves them.